Robin (Workplace), the integration that connects Claude to the Robin workplace platform, gives users a view of their own desk bookings. Through Claude, a user can see upcoming bookings. The integration also shows patterns in how that person uses the office, such as their usual desk and the days they are normally in.